What does the advisor model get to read when an executor model asks it for guidance? The server assembles that material from the conversation transcript, and the executor can't add to it through tool arguments. In a response from the Claude Messages API's beta advisor tool (header `advisor-tool-2026-03-01`), this shows up as an always-empty `input` on the `server_tool_use` block, which an `advisor_tool_result` block then follows in the assistant's `content`:

```json
{
  "type": "server_tool_use",
  "id": "srvtoolu_abc123",
  "name": "advisor",
  "input": {}
}
```